A student may have a finished profile at the old cache path `~/.claude/plugins/cache/claude-for-legal/law-student/*/CLAUDE.md` and nothing at the config path `~/.claude/plugins/config/claude-for-legal/law-student/CLAUDE.md`. Provided the cached file is populated, with no `[PLACEHOLDER]` markers left in it, it is copied over to the config path and the user is told what was migrated. The migration is part of the `cold-start-interview` skill in the law-student plugin of Anthropic's claude-for-legal repository.